**Q: Honest question from someone who skips every onboarding wizard: why bother with the privacy-legal interview at all?**

Every command in the privacy-legal plugin (anthropics/claude-for-legal) reads from the configuration that the interview writes, and the cold-start-interview skill gives that as its reason for setup. A generic configuration produces generic output: a default DPA (data processing agreement) position, a default PIA (privacy impact assessment) format and a default DSAR (data subject access request) workflow. It also produces a review that treats a B2B processor agreement the same as a consumer-controller one.

The skill names three things worth supplying: your actual regulatory footprint, your actual DPA positions and your actual PIA house style. In its words, "The more specific your answers, the more the outputs will feel like yours."